A technical lead at a ticketing company is tired of features that start with vague goals like "it should work reliably" and with open questions about the project that nobody has answered. He wants those matters closed before coding begins. The architect agent in Harness Loop by Thinh Le, a Claude marketplace plugin, owns stage 2, technical design, and is used before implementation. Its listing gives it four things to settle: architecture, exact contracts, failure modes, and acceptance criteria written as checks. It also resolves project facts that are still unknown. The contracts matter in the following stage, since the plugin's builder agents run in parallel against the same contracts. He uses the architect on the new refund feature before handing any slice to a builder.